**Q: How do you tell "no exemption" apart from "wrong model"? Both seem to give me the same failure after our Enterprise Frontier Safeguards application went through.**

They do fail the same way. The data retention exemption lets an organization that already has Legacy zero data retention (Legacy ZDR) use supported Covered Models, the models that require data retention, under Legacy ZDR. To test it, send one request from a Legacy ZDR workspace in an internal use organization to a supported Covered Model.

If the request succeeds, the exemption is in place. A data retention error has two possible causes: the organization lacks the exemption, or the exemption doesn't support the model that you picked. Confirm that the model is a supported one before concluding that the exemption is missing.